403 and 404 point to different problems on Claude Models on Google Cloud (Anthropic managed). A 403 may be Google's: `claude.googleapis.com` might not be enabled on the project, or the caller might hold neither `roles/claude.user` nor `roles/claude.admin`. Organization-level routes (paths starting `/v1/organizations/`) accept only `roles/claude.admin`. A 404 `not_found_error` for a model says that the organization lacks access to that model, and the remedy is to use another one.